**Q: I'm trying to work out whether Anthropic is still fetching my identity provider's keys. What can I see from Terraform?**

Look at `poll_status` on the `anthropic_federation_issuer` resource in the Anthropic Terraform provider. It reports the live state of Anthropic's polling of the issuer's JWKS (JSON Web Key Set) through three read-only fields.

The number `consecutive_failures` counts the consecutive fetch failures since the last success. The string `last_fetched_at` records when the last successful fetch completed. The string `next_poll_at` says when the next fetch is scheduled, and it is null if polling is paused. The whole `poll_status` attribute is typically null for issuers with inline keys, because those are not polled.